The customer-support breakout is a hands-on exercise in Anthropic's agent-sdk-workshop repository (anthropics/agent-sdk-workshop). Participants build a tier-1, or first-line, support agent that does three things: it triages tickets, searches a knowledge base, and then either resolves each ticket or escalates it. The exercise asks for good judgment about which of those two endings a ticket deserves, so an agent has to recognize when it can close a case itself and when the case should be passed on.